For test material, the On-Call Kit (GitHub repository anthropics/oncall-kit) keeps a corpus of incident threads in the directory `test-fixtures/corpus/threads/`. One made-up thread there follows the whole arc of an on-call incident in chat form, moving from alert to investigation, then root cause, fix and resolution. It opens with a `runner-orphans` alert, includes a check with `kubectl get nodes | grep NotReady` (read-only), and closes with "metrics back to baseline. resolving." The events did not happen, and the title line says so with the words "FICTIONAL — test fixture". That thread is the file `INC-2024.md`.